**`build-eval` or `hillclimb` first?**

`/claude-api build-eval` comes first. It produces the two things that `/claude-api hillclimb` needs: an eval script for your Claude-powered app and a baseline number. The hillclimb flow then picks up, running that eval, reading the failures, changing the codebase and repeating until the score stops moving or the budget runs out. If hillclimb finds that no eval exists, it stops and routes you to `build-eval`, because iterating with nothing to measure against is just editing and hoping. Come back once both the script and the baseline exist. Teams that already have a runnable eval from elsewhere can go to hillclimb, where that eval gets audited before the first round.